An `auto` evaluation with a nested `allow` on a Claude Managed Agents tool-use event means that the server determined the call to be safe and the call ran. `auto` is the permission policy under which the server evaluates each call. The event's top-level `evaluated_permission` is `"allow"` as well:

```json
{
  "evaluated_permission": "allow",
  "evaluation": { "type": "auto", "evaluated_permission": { "type": "allow" } }
}
```

For an `agent.custom_tool_use` event, read `"allow"` as permission for your application to run the call.